Rosalind maintains a terminal coding assistant for her team. Engineers complain that when they already know which packaged workflow they want, they have to hint at it and hope the model picks it up.

Her assistant supports Agent Skills, the open standard in which a skill is a directory with a `SKILL.md` instruction file, and what it lacks is user-explicit activation. An agent that supports Agent Skills should let users activate a skill directly, without waiting for the model to decide. The most common pattern is a slash command or mention syntax that the harness, meaning the agent software around the model, intercepts:

```
/skill-name
$skill-name
```

The exact syntax is the implementer's choice. Rosalind picks the slash form, so an engineer who types `/pdf-processing` gets that skill at once.